**Q: I ran the same CSV-to-JSON prompt in Claude Code at low, default and max effort. Max used the most tokens, but every script works. So what did I pay for?**

Open the three `csv_to_json.py` files side by side. The token totals from `/usage` tell you how much each session spent, and the scripts show where that spend went: the difference in how much got built is the difference you paid for.

Effort is the signal that tells the model how many resources to put into a task, so a higher level invites more work on the same request. If a lower level shows no drop in quality for a task that you know is simple, that is the case for adjusting down, one level at a time.